Suppose a private equity firm asks Claude which portfolio companies are ready for exit, with valuation ranges and expected returns. With Databricks connected, Claude might have Genie (plain English to SQL) identify holdings kept over 3 years and retrieve their latest financials. The firm's own example Unity Catalog functions could follow: `calculate_normalized_ebitda()` for private equity adjustments and `compute_portfolio_irr()` for IRR and MOIC (money on invested capital). A last Genie query on market comparables would supply multiples for valuation ranges. Claude Academy presents this hypothetical workflow as Portfolio Exit Readiness Analysis.